A platform engineer wants a catalog entry to say which Claude Code versions a plugin is meant for. His first try in `marketplace.json` was `"engines": ">=2.1.0"`, and his second was `"engines": { "claude-code": "recent" }`.

The `engines` field of a plugin entry is the right place, but both tries have the wrong shape. It must be an object, and its `claude-code` key must hold a version range:

```json
{
  "name": "deploy-helper",
  "source": "./plugins/deploy-helper",
  "engines": { "claude-code": ">=2.1.0" }
}
```

`claude plugin validate` treats the two mistakes differently. A non-object `engines` gets a Warning. A `claude-code` value that isn't a range gets the Error `Must be a version range such as ">=2.1.0"; got "<value>". It will be ignored at load time.` In both cases Claude Code ignores the invalid value at load time, so the version he intended isn't applied until he corrects it.